`parentSettingsBehavior` set to `"merge"` lets a Claude Desktop policy apply alongside Claude Code managed settings, but it doesn't make the policy win conflicts. Values in an SSH host's managed settings, in server-managed settings, or in a gateway's `code` settings take priority over the policy's values. If one of them sets `sandbox.enabled` or `sandbox.failIfUnavailable` to `false`, the sandbox is loosened, and SSH sessions can run even with `sshHostSandboxUnavailable` set to `refuse`.